**Need roughly 1,200 file calls a minute at peak. Possible?**

*Our pipeline makes heavy use of the Claude Files API, and since those operations cost nothing I assumed there was no cap.*

Free doesn't mean unlimited here. File-related API calls are rate limited to approximately 500 requests per minute, so a peak of 1,200 is more than double the standard limit. The number is approximate, so leave some margin rather than targeting exactly 500.

You have two routes. Spread the calls out so that they stay under about 500 per minute, or request a higher limit by contacting sales at sales@anthropic.com.